**Once I save our settings in the Enterprise Admin Console, every device is locked to them, right?**

No. The Enterprise Admin Console alone doesn't keep a device on your organization's settings. Anthropic hosts your Claude Desktop 3P configuration, and the app downloads the settings that apply to a user who signs in with a work account, but that delivery isn't a lock on the device. If you want devices held to your configuration, add controls of your own, which come in three kinds: device, network, and provider controls. Decide which ones you want and put them in place before the first user signs in, as part of preparing devices.